Every tool call in a Claude API response needs a matching result before a thinking agent continues. A Python program first appends `response.content` unchanged as an assistant message, since altered thinking blocks trigger a 400 error. It then builds one block per `tool_use` block, here looking up IDs in a `RECORDS` dict:

```python
{
    "type": "tool_result",
    "tool_use_id": block.id,
    "content": RECORDS.get(str(block.input["id"]), "Not found"),
}
```

These blocks go together into a single user message, and the request is sent again. The cycle, called the tool loop, ends once `response.stop_reason != "tool_use"`.